The frontmatter summary in the plugin-dev agent-development skill covers five YAML fields at the top of a Claude Code plugin agent file. Four are required: `name` in lowercase with hyphens (such as `code-reviewer`), `description` as prose triggers, `model` as one of `inherit`, `sonnet`, `opus` or `haiku`, and `color` as a color name (such as `blue`). The fifth, `tools`, is optional and takes an array of tool names such as `["Read", "Grep"]`.